Validation rules for a nonprofit accounting tool's usage import reject any empty account field, and Claude Code rows keep landing in the error bin.

Two dimensions in the Claude Code Analytics API (Admin API) describe the account behind the usage, and one may be empty. `customer_type` is either `api` or `subscription`. `subscription_type` is `enterprise`, `team`, or `null` when no subscription type was reported, so the import has to accept a row like this:

```json
"customer_type": "api",
"subscription_type": null
```

Whatever these fields hold, records cover only usage authenticated against your Claude Console organization. Someone who signs in to Claude Code with a Pro, Max, Team or Enterprise plan has that usage attributed to their claude.ai organization, and this API doesn't return it. Claude Enterprise organizations get that activity from the Claude Enterprise Analytics API, which uses an Analytics API key.